**`repeat` on the `key` member**

`repeat` is an optional count accepted by the `key` member of `computer_toolset_20260801`, Claude's computer use toolset. Its value ranges from 1 to 100. Your application executes the call, so your `key` handler has to honor the count. A handler that ignores fields it doesn't recognize would press the key a single time. Adding this support is one of the steps in migrating from `computer_20251124` or `computer_20250124`.